An EFS bucket held by a customer is storage in Amazon S3 or Google Cloud Storage that belongs to the customer of a platform, a business serving its own customers with Claude. EFS stands for Enterprise Frontier Safeguards. Holding the bucket doesn't oblige the customer to bring a key as well: a key of their own is optional, so the arrangement works as a bucket alone or as a bucket plus a customer key.